**Q: For an npm server in the MCP Registry, `identifier` and `name` should be the same string, right?**

They are two different values. In `server.json`, the file that describes a Model Context Protocol (MCP) server to the MCP Registry (in preview), the top-level `name` is the server name, such as `io.github.username/email-integration-mcp`. The `identifier` inside a package entry is the npm package name. An npm entry looks like this:

```json
{
  "registryType": "npm",
  "identifier": "@username/email-integration-mcp",
  "version": "1.0.0",
  "transport": { "type": "stdio" }
}
```

Here `@username/email-integration-mcp` is the value found in the `name` field of the package's `package.json`. Put the npm package name in `identifier`, and keep the `io.github.username/...` server name in the top-level `name` of `server.json`.